An organization may want Claude to work with its own proprietary tool or service, something that existing third-party servers do not cover. The route for a developer in that position is to write a server that exposes the tool through the Model Context Protocol (MCP) and host it on the internet. The result is a custom remote MCP server, which Claude reaches through a Custom Connector just as it reaches servers provided by other developers.